The USAFacts Government Data Connector for Claude lets users ask about a range of topics drawn from government data. Its Claude marketplace listing gives five examples: unemployment, housing, inflation, federal spending and the national debt. The listing introduces them with the words "topics like," so they are offered as examples of what to ask about after opening a prompt with "use usafacts".